**Why a link to a sibling plugin can go missing**

A plugin author links a skill from a neighboring plugin, installs the plugin in Claude Code, and finds the linked skill absent. Check how the plugin was installed. If it came from a local path, or from a marketplace entry with a `command` source left at the default `mode` of `copy`, the omission is expected. In those cases Claude Code keeps just the symlinks whose targets are inside the plugin's own directory and drops the rest, even when the target belongs to the same marketplace.